**Seeing which connectors members want**

Demand for connectors in a Claude Enterprise organization can be viewed per connector or per individual ask, and both views cover current members. The per-connector view reports `pending`, `approved`, or `denied` plus the decider, at `GET /v1/organizations/connector_requests` (add `/{directory_connector_id}` for one connector). The per-ask view yields an entry every time a member asked, at `GET /v1/organizations/connector_requests/{directory_connector_id}/requesters`. Both need the `anthropic-beta: ce-connectors-2026-09-16` header, because they are part of the Admin API's beta Connectors API, which organizations with HIPAA readiness enabled can't use.